Before adding a "Which project?" question to his MCP server's tool, Lars starts sketching a database table to remember who was asked what. He assumes that any follow-up question forces the server to track its users.

It does not. In the 2026-07-28 Model Context Protocol (MCP) specification, elicitation, where a server asks the user for information through the client, does not require the server to maintain state about users when it uses the multi round-trip requests mechanism. The server returns an `InputRequiredResult` containing the question, and the client retries the original request with the answer inside `inputResponses`.

Lars may still choose to store state, but rules then apply. The server MUST securely associate that state with individual users, following the guidelines in MCP's security best practices document, and the state storage MUST be protected against unauthorized access.